# Code review: a Python gate for marketplace validation reports

A Claude Enterprise team's build uploads zipped plugin marketplaces to Validate Plugin Marketplace Archive, the Plugins API endpoint that checks whether a marketplace would synchronize into claude.ai. The submitted Python function receives the parsed JSON report:

```python
def gate(report):
    if report["plugin_warnings"] or not report["valid"]:
        return "fail"
    return "pass"
```

**Warnings are treated as failures.** The report's `valid` field is true when `marketplace.json` is well-formed and no plugin would be skipped, and warnings never turn it false. Skipped plugins are listed in `plugin_errors`, one entry each, while `plugin_warnings` lists each plugin with warnings through its `name` and `warnings`. Blocking on warnings is stricter than the API's verdict and should be a deliberate choice.

**Retryable outcomes are lost.** Seven values of `manifest_error_code` call for sending the same request later. Other codes usually mean a fix described in `manifest_error`, and since more codes may be added, the function needs a default branch.

```python
RETRY_LATER = {
    "marketplace_host_rate_limited", "marketplace_host_server_error",
    "marketplace_host_timeout", "marketplace_host_unreachable",
    "marketplace_repo_access_denied",
    "marketplace_validate_deadline_exceeded",
    "marketplace_validate_network_error",
}

def gate(report):
    if report["manifest_error_code"] in RETRY_LATER:
        return "retry"
    if report["manifest_error"] is not None:
        print(report["manifest_error"])
    for plugin in report["plugin_errors"]:
        print("skipped:", plugin["name"])
    for plugin in report["plugin_warnings"]:
        print("warning:", plugin["name"], plugin["warnings"])
    return "pass" if report["valid"] else "fail"
```

**Retries need pacing.** The organization gets 10 validation requests per minute, shared between the archive and repository endpoints. Every call additionally uses up part of the 300 per minute that Plugins API `GET` requests share, so the caller should cap and space its retries.